Billing detail updates on a Claude Team plan, such as a newly added Tax or VAT ID, apply only to future billing cycles. Invoices that were previously completed cannot be updated retroactively. If an organization saves a new Tax or VAT ID today, its already finished invoices will not gain that ID, while later billing cycles will reflect it.